**Q: Sonnet, Opus, Fable: which do I pick in Claude Cowork?**

Anthropic's July 16, 2026 guidance matches each model in Claude Cowork to a kind of work. Claude Sonnet 5, the default at that date, is for everyday tasks you would handle yourself in quick passes. Claude Opus is described as a dependable choice for deep work with a clear shape, where you know what the end result looks like. Claude Fable 5 is for the projects that feel the most complex or ambiguous, including ones that may have been out of reach for prior models. Because Claude Fable 5 isn't the default, you have to select it.